`event.content_block.type` identifies the kind of block that is opening in a Claude API stream handled with the TypeScript SDK. It is read on `content_block_start` events, which signal the start of a block, and the values `"thinking"` and `"text"` separate reasoning from the response. A program can use it to print a heading ahead of each part.

```typescript
// stream comes from client.messages.stream({ ... })
for await (const event of stream) {
  if (event.type === "content_block_start") {
    if (event.content_block.type === "thinking") console.log("\n-- Reasoning --");
    if (event.content_block.type === "text") console.log("\n-- Answer --");
  }
}
```